QA engineer Hye-jin wants her testing agent to start with a few log-reading functions and receive browser control only once it finds a front-end bug.

That plan doesn't fit `add_tools()` in the Anthropic Python SDK tool runner. Runnable toolsets, such as the browser toolset that drives a real browser or the computer toolset that drives a desktop, can't be added or removed during a run: a runner keeps the ones it was created with. A runner that needs the browser toolset must therefore have it from creation.

With `betas=["inline-tools-2026-09-15"]`, `runner.add_tools()` takes function tools and raw tool definitions, as `tool_runner(tools=...)` does, and the whole definition is sent to the model either way. It does not take a runnable toolset, a raw definition of a toolset that the runner has, or a tool named like one of its toolsets.